**Q: I just joined a team with a big pile of Qlik content and I have no idea what's in there. Could Claude help me look around and judge what's worth relying on?**

The Qlik listing in the Claude Marketplace covers that kind of exploration. Connected to your Qlik Cloud tenant, it lets you search and explore three kinds of content: apps, datasets and data products. It also lets you inspect schemas, profiles and trust scores. A newcomer could therefore search for a dataset first and then look at its schema, its profile and its trust score before using it. Among the tools listed for the integration, `qlik_describe_app` is the one whose name refers to describing an app.